A data governance manager in the middle of a reorganization assumes that AI projects must wait until her records are tidy. Anthropic's case study on Athena Intelligence, a platform built on Claude, describes a customer in a similar state. A global food and beverage company came to Athena with business units being renamed, databases being merged and legacy systems full of conflicting records. A prior AI platform had failed in that same environment because it needed clean, consistent data to function. Athena CEO Brendon Geils said his company's advice had changed: "Last year, we would say 'you need to clean your data first.'" He continued, "Now, the agents are better than humans at handling messy data." That comparison with humans is Geils's claim.